**Why a session needs an agent first: a textbook passage on Claude Managed Agents**

Claude Managed Agents separates what an agent is from what it is doing at the moment. The first is the *agent*, a configuration that the platform persists and versions. The second is the *session*, a stateful interaction that refers to an agent by its ID. Because of that reference, the order is fixed: every flow begins with `POST /v1/agents`, and until an agent exists, no session can be started.

Little is needed for that first request. The agent object defines nine fields, namely `name`, `model`, `system`, `tools`, `mcp_servers`, `skills`, `description`, `multiagent` and `metadata`, yet just `name` and `model` are mandatory:

```json
{
  "name": "Changelog writer",
  "model": "claude-opus-5-6"
}
```

Both keys appear directly in the body. The API is flat, so no `agent:{}` wrapper surrounds these or any other agent fields.

The word `agent` does appear as a parameter elsewhere, on the session call. A setup step runs `agents.create()` a single time and records the `agent_id` in config, an environment variable or a database. From then on, each invocation of the application performs `sessions.create(agent={type:..., id: ID})` with the recorded value.

This pattern is summarized as "create once, run many, update in place". An agent is a persistent resource, not a parameter to rebuild for each run. When the changelog writer needs a better prompt, the existing agent is updated and keeps its identity. An application that made a new agent for each run would end up with many unrelated objects, which defeats the purpose of versioning one.